Code that parses a summary response from the Claude API will find exactly one element in the `content` array. There is no answer to display to the user and no thinking to store, only the object holding the summary. That element has `"type": "compaction"`, and the response signals what happened by setting `stop_reason` to `"compaction"` as well. This is the shape returned by on-demand compaction, the beta feature enabled through the `compact-2026-09-04` header.